**Deciding quickly whether a processing activity needs an assessment**

A privacy team looking at a new data processing activity needs a fast answer on three possibilities: the activity can go ahead, it needs a PIA (privacy impact assessment), or GDPR makes a DPIA (data protection impact assessment) mandatory. The team also needs to know whether the activity clashes with the privacy policy and what to do next. In Anthropic's anthropics/claude-for-legal repository, the Privacy Counsel plugin (`privacy-legal`) handles these questions with a skill named `use-case-triage`, whose answers a lawyer then reviews and verifies.